**Real-time edits and data retention**

Clearing of tool uses and clearing of thinking on the Claude Platform both happen in real time. The feature that performs these edits carries the status "eligible" for zero data retention, abbreviated ZDR, with the caveat that Covered Models are subject to restrictions. That feature is context editing, which is in beta and selectively removes content from conversation history.